# Troubleshooting scripted Claude Code runs

These entries cover Claude Code used from scripts, mainly non-interactive mode with the `-p` flag.

## MCP tools are missing at the start of a non-interactive session

MCP (Model Context Protocol) servers may not have connected yet. Set `MCP_CONNECTION_NONBLOCKING=0` to make a non-interactive session wait for them at startup. Check how the run is invoked too. With `-p` and without `--input-format stream-json`, Claude Code waits for still-pending servers before the first turn whatever this variable says. Passing `--mcp-config` explicitly gives that wait a longer deadline, with an exception for cached servers.

## Startup waits, but a slow server is still left out

Blocking startup has a limit. `MCP_CONNECT_TIMEOUT_MS` is the number of milliseconds that a non-interactive session waits for the connection batch before it snapshots the tool list, and the default is 5000. It applies when `MCP_CONNECTION_NONBLOCKING=0` or for servers marked `alwaysLoad: true`.

```bash
export MCP_CONNECTION_NONBLOCKING=0
export MCP_CONNECT_TIMEOUT_MS=15000
```

## A setup script stops at a prompt for a secret

Adding an MCP server with `--client-secret` prompts interactively for the OAuth client secret. For servers that require pre-configured credentials, put the secret in `MCP_CLIENT_SECRET` and the prompt is avoided.

## A run with `--json-schema` fails after several tries

When the response fails validation against the schema in `-p` mode, Claude Code tries again up to the cap in `MAX_STRUCTURED_OUTPUT_RETRIES`. The value counts attempts: the default of 5 is one first attempt and four retries. If all of them fail with no valid output, the run fails. A workflow subagent whose structured output fails validation is held to the same cap.